`due_before` and `vendor_name` are the two constraints that the QuickBooks report traps file in Anthropic's Small Business plugin names for `qbo_accounting_get_ap_aging_detail`, the row-level accounts payable (A/P) aging call. Skills use `due_before` for a date window and `vendor_name` for one vendor. Aging reports must be constrained or they overflow the output limit, according to the file. A constrained call returns only part of the book, so the whole-book payables total comes from the balance sheet's A/P line.